A role can hold nearly all product-feature entitlements through one permission row, with two limits. Model-access entitlements are not included, and `inference_hooks_inspection` is excluded, since only a row of its own gives a role that entitlement. In the Anthropic Terraform provider (public beta), the `anthropic_beta_rbac_role_permissions` data source shows this broad grant on the `organization` resource with the action `capability_access_all`.